"There are no outsiders in this channel," says Hana, an IT lead at a retailer on Slack Enterprise Grid. The channel shows up in a single workspace and every member is an employee, yet Claude's calls through the company gateway keep failing there.

The gateway is a Claude Tag federated connection, set up through **Federated agent access**. Under the **Channel only** setting, channel-only access applies in a channel shared across workspaces even when no guest is present, and that can make a federated connection fail. Hana's channel was created at the Enterprise Grid organization level. Claude Tag counts such a channel as shared across workspaces, even if it appears in only one workspace.

Counting members therefore doesn't settle the question, and Hana looks at where the channel was created. If Claude can't use federated connections in that channel, her team asks from a channel that has no guests and isn't shared.